**The `pending` field in work queue statistics**

`pending` counts the work items that are being processed in an environment's work queue. Being processed here means that an item has been polled but not acknowledged. The field is a number with a default of 0. It appears in the `BetaSelfHostedWorkQueueStats` object returned by Get Queue Statistics, the beta Claude API endpoint at `GET /v1/environments/{environment_id}/work/stats`.